**One procedure, two callers: `design-space-explore` and `rfq-to-quote` path B**

In the Claude for Manufacturing plugin, two skills share the procedure in `adapt-prior-model.md`, which copies an existing Fusion model into a new document, changes some driving parameters there, and never writes to the model it started from. They differ as follows.

| | `design-space-explore`, step 4 | `rfq-to-quote`, step 7, path B |
|---|---|---|
| Frequency | Once per variant | Once per quote line |
| Starting model | The engineer's base model | A different prior part's model, named by the customer or estimator |
| Origin of the changes | The variant plan | The customer's drawing |
| New document name | The variant's ID, traceable to its parameter set (`variant-generation.md`) | `<inquiry>_L<line>_<part>_R<rev>`, as for a model built from a drawing |
| Alternative to a new document | A clearly named configuration of the base, if the engineer asked for one | None |
| Failed regeneration | Row marked `regeneration_failed`; the batch continues | Line falls back to C2, meaning built from the drawing in a fresh new document |
| Where the run is recorded | Variant manifest: `base_model`, per-variant `document_ref` | Geometry estimate: `base_model_ref`, `document_ref`, `document_integrity` |

For both callers, the model must regenerate with no failed feature once the parameters are applied, and a failure is reported with the feature that failed and why. Both read back bodies, bounding box and volume; path B also checks each changed dimension against the drawing value it came from.

The content of the record is common too: the prior model's reference and version, the new document's reference, each parameter as *from → to*, the regeneration result, both integrity lists (bodies and sketches before and after the changes), and the check that the prior model was left untouched.